A travel company is moving three services to keyless Claude API access: an itinerary writer on AWS, a review classifier on Kubernetes, and an internal help bot whose identity comes from Okta. The engineer doesn't want to look up each provider's token format by hand.

In the Claude Console, the **Connect workload** wizard for Workload Identity Federation offers tiles for GitHub Actions, AWS, Google Cloud, Microsoft Entra ID and Kubernetes. Picking one prefills the issuer URL pattern along with the match fields that the provider's JWTs support. Those fields are the conditions an incoming token must satisfy. The itinerary writer and the classifier each have a tile ready.

Okta has no tile of its own. For it, and for any other standards-compliant provider such as SPIFFE, the engineer selects **Custom OIDC**.